"Where do the plugins show up?" asks the developer of a museum group's staff onboarding site. She wants to show new hires which plugins the Claude Enterprise organization offers. She has gone through the Compliance API's directory endpoints for organizations, users, roles and groups without finding any, and she is about to ask for a second credential.

She doesn't need one for reading. Plugins and plugin marketplaces live in the Plugins API, which is part of the Admin API and not of the Compliance API. Her existing Compliance Access Key (`sk-ant-api01-...`) can call the Plugins API's read endpoints directly under two conditions: the Compliance API is on, and the key carries the `read:compliance_org_data` scope. The access covers reads only. Creating, changing or deleting plugins takes an Enterprise Admin API key with `write:plugins`.